Permissions are part of how Lattice's entry on the Claude marketplace describes its plugin. The listing says that Lattice data enters the flow of work on the basis of the same permissions customers already trust. The component it credits with doing this is Lattice MCP, which connects context such as feedback, goals and updates into Claude.